Two colleagues at a federal lab compare screenshots of Claude usage. Ravi works on the East Coast and Elena on the West Coast, and the same spike in activity is labeled with different times on their screens. Ravi also wonders whether the numbers come from some separate tally that could disagree with the limits applied to their users.

Both questions have answers in how the Claude for Government Analytics page works. On its **Overview** tab, times are shown in the browser's time zone, so two owners whose browsers are set to different zones see different time labels for the same activity. As for the source of the numbers, usage figures on the Analytics page are compiled from the same metering that enforces users' spend limits. The **Breakdown** tab, which is in beta, differs from Overview in that it uses UTC days.